`resp.Body` carries the file content in the response from `client.Files.Download`, the Anthropic Go SDK call used to fetch a Claude Managed Agents (beta) session file. The caller drains it with `io.ReadAll(resp.Body)`, closes it with `resp.Body.Close()`, inspects the read error, and finally has bytes to write to disk. The call should be made only for files whose `Downloadable` field is true, since the others produce a 400.

```go
resp, err := client.Files.Download(ctx, f.ID, anthropic.FileDownloadParams{})
if err != nil {
    panic(err)
}
data, err := io.ReadAll(resp.Body)
resp.Body.Close()
if err != nil {
    panic(err)
}
```